**Q: For total token usage I add up every token attribute on my Claude OpenTelemetry spans, including the token counting ones. That's right, isn't it?**

Leave the token counting one out. The attribute `anthropic.message.count_tokens.input_tokens`, an `int` on `anthropic.messages.count_tokens` spans, is the token count returned in the response to `POST /v1/messages/count_tokens`. It isn't usage, so don't include it when you sum token usage.

Both the Anthropic SDK and the Claude API emit a span with that name, but only the SDK span has this attribute. The same holds for `gen_ai.request.model`, the request's model: look for it on the SDK's token counting span, since the API's span for the request has neither.